The `iat` claim is the issued-at timestamp of a Zoom Meeting SDK JWT (JSON Web Token). In the Zoom plugin's Meeting SDK authorization reference it is backdated by 2 hours:

```javascript
const iat = Math.floor(Date.now() / 1000) - 7200; // 2 hours in the past
```

The reference explains that this satisfies Zoom's requirement that `exp - iat >= 2 hours`, where `exp` is the expiration timestamp. With `iat` moved back, `exp` can fall only 10 seconds after generation, and the token stays short-lived.